Per-attempt pricing is how refusals and fallback are charged on Claude Platform. Each attempt takes the prices of the model that ran it. A billed refusal (a declined request that is charged) uses the refusing model's prices. The retry on the fallback model is a separate charge at that model's prices, added to any charge for the refusal. Neither refusals nor fallback has a charge of its own beyond those model prices.